Lossless stream reconnect is the pattern that a Rust client for Claude Managed Agents (beta) uses after a session's event stream drops. It has three steps. Open the stream again with `events.stream(&session.id)`, read the session's history with `events.list(&session.id).auto_pager()`, and skip every event whose ID the client has already handled.

```rust
let events = client.beta().sessions().events();
let mut stream = events.stream(&session.id).await?; // 1. reopen
let history = events.list(&session.id).auto_pager(); // 2. read the history
// 3. skip event IDs that were already handled
```